# Portal, Webhooks Endpoint and Meetings Endpoint Compared

The guide "Meeting Details with Event Subscription", part of the partner-built Zoom plugin in anthropics/knowledge-work-plugins, has a developer work with Zoom's Marketplace portal and with two API endpoints. Each serves a different job.

**The Marketplace portal creates subscriptions.** An event subscription is the setting that makes Zoom deliver chosen events to an app by webhook, and the guide recommends the portal for most apps. The developer opens the app at marketplace.zoom.us, goes to Feature → Event Subscriptions and clicks Add Event Subscription. A subscription name and an event notification endpoint URL are entered, the events are selected, and the subscription is saved and activated.

**`https://api.zoom.us/v2/webhooks` verifies them.** According to the guide, subscriptions are configured in the portal at app creation time, and this endpoint lets a developer check their status afterward. The request lists the app's webhook subscriptions, and the sample uses `fetch`.

**`https://api.zoom.us/v2/meetings/{meetingId}` reads one meeting.** A GET request here returns the meeting's details. The sample function, `getMeetingDetails(meetingId, accessToken)`, uses axios and expects a valid OAuth access token.

Both API requests authenticate in the same way:

```javascript
headers: { 'Authorization': `Bearer ${accessToken}` }
```

The two samples differ in error handling. The webhooks snippet simply logs the response, while `getMeetingDetails` reports an HTTP 404 as a meeting that was not found, reports an HTTP 401 as an invalid or expired access token, and rethrows every other error.